**Just found the Grafana (self-hosted) plugin for Claude Code. How do I get going, and what do I type?**

Install the plugin, then configure two things: your Grafana URL and your Grafana service account token. After that you write prompts in natural language. The plugin's listing in the Claude marketplace suggests these examples:

- "Show me all dashboards related to API latency"
- "Query Prometheus for the p99 request duration over the last hour"
- "Create an alert rule for when error rate exceeds 5%"
- "Search Loki logs for errors in the auth service"
- "List all active incidents and their current status"

The plugin also requires Docker. The alert-rule prompt is a write operation, which the Editor role enables.